A deny on `CreateMemoryStore` (`POST /v1/memory_stores`), `UpdateMemoryStore`, `ArchiveMemoryStore` (`POST /v1/memory_stores/{id}/archive`) and `DeleteMemoryStore` (`DELETE /v1/memory_stores/{id}`) closes every write route under `/v1/memory_stores` on Claude Platform on AWS. These are AWS IAM actions in the `aws-external-anthropic` namespace. The deny does not cover writes made through a session. Any principal that keeps `CreateSession` can attach the store to a session, where access defaults to `read_write`, and the agent in that session can then write to the store.